**Adapting samples to Claude Models on Google Cloud (Anthropic managed)**

Claude Models on Google Cloud (Anthropic managed) can run samples written for the Claude API, which normally create the Claude API client and read an API key. In SDK code, swap the import and the client constructor for those of the Google Cloud client, which is in beta. In Python the replacement lines are:

```python
from anthropic import AnthropicGoogleCloud

client = AnthropicGoogleCloud()
```

For cURL, change the base URL, send a Google token in `Authorization: Bearer` instead of `x-api-key`, and place the workspace ID in the URL.